Reviewers reading an eval transcript often want the assistant's reasoning available without having it fill the page. The hillclimb report handles this by showing extended thinking as collapsible, provided the text is stored in the optional `thinking` string of the assistant's entry.

```json
{ "role": "assistant", "content": "The total is 12.", "thinking": "5 plus 7 is 12." }
```

Identifying which tool ran is handled by a different optional field: `tool_call` and `tool_result` entries put the tool's name in `name`. Both fields belong to `Turn`, the transcript entry type of the hillclimb state schema (v2).